**My teammate says skill-creator doesn't stop at one draft, and that it keeps testing and revising until we're both happy with the skill. Is that how it's meant to work?**

Your teammate is right. The skill-creator skill in Anthropic's claude-plugins-official GitHub repository gives Claude this core loop:

1. Figure out what the skill is about.
2. Draft or edit the skill.
3. Run claude-with-access-to-the-skill on test prompts, meaning Claude with the skill available to it.
4. Evaluate the outputs with the user.
5. Repeat until both Claude and the user are satisfied.

After that, Claude packages the final skill and returns it to the user. The skill also tells Claude to stay flexible, so a user who doesn't want to run a set of evaluations can say so and work informally instead.